**A system prompt that varies cancels the SDK exemption**

Handing the transcript to Anthropic's tooling usually means there is no work to do about edited history invalidating `thinking` blocks on models like Claude Fable 5.2. That holds outright when Claude Managed Agents, claude.ai or Claude Code manages the conversation. One case has a catch: if an application re-renders the system prompt it passes in, the exemption from preserved-thinking migration is lost even though the history is managed for it. That case is the Claude Agent SDK, which requires an unchanging system prompt.